**The 3.0.0 tunnel stack, part by part**

In Claude Enterprise, 3.0.0 is a release of the MCP tunnel stack, meaning the Helm chart and images that you deploy to run a tunnel. Anthropic released it on December 15, 2026. It had three components: the Helm chart `tunnel` at `3.0.0`, the proxy image `tunnel-gateway` at `v1.0.0`, and the tunnel client image `tunnel-client` at `v0.4.9`. The proxy image also ran the setup component.